# Decision guide: classifying intent in the early reachability audit

The early reachability audit is stage 2 of the attack-surface-analysis skill in the Claude Security plugin for Claude Code. It inventories sensitive or complex code paths that are "early", meaning reachable before authentication, without victim interaction, or before the protocol state transition that should gate them. Step 6 gives each item an intent class. The skill notes that early reachability is often deliberate and necessary, so every answer below must come from recorded evidence and never from assumption.

**Does the item's function require running before the boundary?** If it does, the item is intended-early. Identity cannot be checked without parsing the credential, and a session cannot be negotiated without parsing the hello.

**Is the target a library or framework?** Its documented default posture counts as developer intent. Code that is early because the embedding application configures no boundary is intended-early, and the record notes it as such.

**Does nothing about the function require early execution?** When the reachability follows from dispatch structure, a missing or late guard, or an ordering accident, the item is unintended-early.

**Is the evidence genuinely ambiguous?** The skill tells Claude to classify the item as unknown and ask the user.

The class determines what happens next. Intended-early items head the audit-attention list, because they cannot be moved and therefore earn scrutiny in proportion to their exposure. Unintended-early items are findings, along with state-ordering gaps (messages processed earlier than the protocol's required ordering permits) and boundary bookkeeping defects. For each finding, Claude is to name the smallest change that would fix it: add the state guard, check state before parsing, gate the dispatch, or record the crossing. Naming that direction is in scope, while designing and applying the change is not.